`onboarded_at` is an optional field of `external_user_details` on a Claude API user profile (beta, created with `POST /v1/user_profiles`). It records when the entity opened its account with the platform. For a profile whose `access_type` is `application`, that is when the end-user signed up. For a `passthrough` profile, it is when the company became the platform's customer. The value must be a complete RFC 3339 timestamp and can be no more than 1 minute in the future.

```json
{ "external_user_details": { "onboarded_at": "2025-06-01T12:00:00Z" } }
```